**Organization administration in the Anthropic Go SDK, 1.79.0 to 2.7.0**

The Anthropic Go SDK expanded its administration features across five releases:

- 1.79.0 (2026-10-07) added `display_name` to RBAC (role-based access control) roles and deprecated `name`.
- 1.81.0 (2026-10-14) added telemetry destinations to the Admin API and a telemetry destination test endpoint.
- 1.83.0 (2026-10-20) added workspace rate-limit updates to the Admin API.
- 2.5.0 (2026-11-02) added GA (generally available) methods for analytics, spend limits and RBAC.
- 2.7.0 (2026-11-05) added support for signing organization members out everywhere.